**`[runner:exit] account workload drained — exiting`**

The log line `[runner:exit] account workload drained — exiting` comes from a Claude Code self-hosted runner that is shutting down by design. A runner is the process your organization deploys to execute cloud sessions in a self-hosted environment, which is in public beta on Team and Enterprise plans. Once it is no longer running any session, it writes this line and exits. The trigger is having no session left, not the end of a turn. To serve more sessions, start the runner again.